**Training and business data in the Claude Small Business plugin**

The Small Business plugin connects Claude to a company's tools for accounting, payments, CRM, design, contracts, email, files and calendar, and it requires a Pro, Max, Ultra, Team or Enterprise plan. Anthropic doesn't train Claude on the business data used with the plugin. The full policy is in Anthropic's Trust Center.